How much Claude can see in a Supersei sales CRM workspace depends on who is asking. For an admin the view is the organisation, for a manager it is their team, and for an agent it is their own leads. The reason, as the Claude marketplace listing for the Supersei CRM connector explains, is that Claude signs in with the user's Supersei email and inherits the role attached to that user.